**The `organization` resource in a role permission**

`"type": "organization"` inside a permission's `resource` object marks a permission that applies to an organization. It appears in responses from List RBAC Role Permissions, the Claude API endpoint that lists what an RBAC (role-based access control) Role grants and that is available to Claude Enterprise organizations only. Alongside the type, the object holds `organization_id`, the UUID of the organization concerned:

```json
{
  "organization_id": "3c4f5e6d-7a8b-49c0-9d1e-2f3a4b5c6d7e",
  "type": "organization"
}
```